Trying to unblock her team quickly, an Owner named Lucía picked the most permissive option she could find in the organization's settings and added the needed hosts as well. Developers still report that Claude Code cloud sessions in their personal environments reach none of them. Her organization has the unified HIPAA configuration applied.

The permissive option is the cause. Under that configuration, while **Domain allowlist** is set to **All domains**, cloud sessions can't reach any domain allowed under **Allow network egress**.

To fix it, Lucía opens **Organization settings > Capabilities**, finds the **Domain allowlist** row under the **Allow network egress** toggle, and selects **Package managers only** or **None**, accepting the notice if one appears. **Package managers only** opens registries such as npm and PyPI plus a few other hosts, while **None** allows only what she lists under **Additional allowed domains**. Each developer then selects **Limited**, saves, and starts a new session.